A prompt cache keep-alive on Claude Fable 5.2, Claude Fable 5.1, Claude Mythos 5.2 and Claude Mythos 5.1 holds a cached prefix warm while an application is idle. The entry stays on the default 5-minute TTL (time-to-live). Shortly before it would expire, the application re-sends its previous request with this setting:

```json
"max_tokens": 0
```

The call refreshes the entry's timer. Its bill is one cheap cache read, with no output tokens.